**Q: My MCP tool in TypeScript needs to give the model something readable, but my app also wants the raw data. Do I have to pick one?**

No. A tool handler built with the TypeScript MCP (Model Context Protocol) SDK can return both in one result. The `content` field holds text for the model to read. The `structuredContent` field holds the same data as JSON, which applications can use directly, and it matches the tool's output schema, the declared shape of the data the tool returns. The `get_forecast` tool in the MCP weather example server ends this way, where `forecast` is the data object and `formatPeriod` is a helper that turns one forecast period into text:

```typescript
const text = forecast.periods.map(formatPeriod).join("\n---\n");

return { content: [{ type: "text", text }], structuredContent: forecast };
```